An operations planner builds a summary workbook whose formulas pull figures from a second workbook tagged as restricted. The summary itself has no tag. His department's administrator assumes Claude for Excel will refuse the summary because of where its numbers come from.

That assumption is wrong. Sensitivity label blocking, available on Enterprise plans for members signed in with an account in their Claude organization, stops Claude for Excel, PowerPoint, Word, and Outlook from reading documents and email that carry a blocked Microsoft Purview label. It does not cover embedded and linked content, meaning embedded files, links, and formulas or fields that point to other files. A Word field referring to another document, or a file embedded in a slide, is in the same position. If Claude should not read the summary, it needs a blocked label of its own.